**My team likes Google Cloud, and we were planning to pin a Claude managed agent to US inference there. Same as on the other platforms, I guess?**

Don't plan on that. For Claude Models on Google Cloud (Anthropic managed), data residency is listed for the Messages API alone. There you control where inference runs by sending `inference_geo` on `/v1/messages` requests.

The Claude API and Claude Platform on AWS each list data residency for two products: the Messages API and Claude Managed Agents. If your design depends on pinning `inference_geo` in an agent's model configuration, those are the two platforms where that support is listed. Compare their models as well, since the AWS list includes no Claude Mythos models and the Claude API list does.